A ticketing site promises shoppers a reply within a minute. Its developer has been guessing how many tokens equal sixty seconds and rationing the Claude API agent accordingly, but runs still overshoot.

A task budget, one token allowance shared across an agent loop, limits seconds only indirectly. When the limit is in seconds, a clock shown to the model is a better fit. The Claude Cookbook's Python pattern appends elapsed time to the newest user message before each request, against a 60-second `TIME_LIMIT`:

```python
def add_clock(message, seconds):
    clock, last = f"elapsed {seconds:.0f}s / {TIME_LIMIT}s", message["content"][-1]
    if last["type"] == "tool_result":
        last["content"] += f"\n\n{clock}"
    else:
        message["content"].append({"type": "text", "text": clock})
```

Earlier clocks stay in place, so the cached prefix still matches. The developer should also define a timeout in code for cases where the model doesn't respect the clock.